**How to price quantity breaks with quote-build**

A quantity break is a price at one of several order sizes a customer asks about, such as 100 and 1,000 pieces. The cost-buildup reference of the quote-build skill, part of the Claude for Manufacturing plugin, sets out how Claude handles them.

1. **Treat each cost line by its own behavior.** Material rises roughly linearly with quantity. Labor also grows with quantity, though a learning curve often improves it. Setup, the one-time cost of preparing a machine for the job, does not scale at all.

2. **Amortize setup again at every requested quantity.** Because the setup cost is fixed, its share per piece is the same total divided by more units. If setup costs S, it adds S/100 to each piece at a break of 100 and S/1,000 at a break of 1,000, one tenth as much. The reference calls this step the most common arithmetic error in hand-built quotes and also the easiest to get right mechanically.

3. **Display the setup contribution beside each per-unit price.** With that figure visible at every break, the customer can see why a piece is cheaper at 1,000 than at 100, and the estimator has what is needed to defend the spread.

4. **Check each quantity against what the plant has actually run.** When a requested quantity lies far outside that experience, Claude flags the extrapolation explicitly. In the reference's words, "A price at 50,000 derived from experience at 500 is an extrapolation, not a quote, and saying so protects everyone."